A developer calling a Claude 4.6+ model through the Claude API can let the model itself judge whether a request calls for reasoning and how far to take it, while trading cost against quality with the `effort` parameter. That combination is the recommendation for these models. It applies to Opus 4.6 and later, Sonnet 4.6 and later, Fable 5, 5.1 and 5.2, and Mythos 5, 5.1 and 5.2. The mode is called adaptive thinking, and Go SDK code requests it with `ThinkingConfigAdaptiveParam`.